**I've been cataloguing the tools in our Claude plugins and need exact names. Which ones in the Fitch Solutions plugin begin with "cs-"?**

Ten of the 18 tools on the Fitch Solutions plugin's Claude marketplace listing carry the `cs-` prefix:

- `cs-get-article-headlines`
- `cs-get-articles-content`
- `cs-get-business-profile`
- `cs-get-companies`
- `cs-get-core-scores`
- `cs-get-credit-views`
- `cs-get-cs-views`
- `cs-get-deals-and-tranches`
- `cs-get-event-risk`
- `cs-get-key-metrics`

A few names are easy to mistype. The headlines tool uses the singular "article," while `cs-get-articles-content` uses the plural. Also, `cs-get-credit-views` and `cs-get-cs-views` are two separate entries. All ten begin with `cs-get-`, and the plugin's other eight tools start with `rdr-`.